**"New chat" only makes chats. Where do I start a deck or grab a template?**

Just got the redesigned Claude sidebar, and I want to make a slide deck without opening a blank chat first.

**Answer:** Hover over "New chat" rather than clicking it. In the new look (the beta layout for Claude on the web and Claude Desktop on Free, Pro, Max, and Ultra plans), clicking "New chat" starts a chat, while hovering reveals an arrow. Click that arrow to begin a project, doc, deck, or design. You may see "Create" instead, and it serves the same purpose. Templates are under that arrow or Create too, and you can also reach them through New in Library, the sidebar area that holds your chats and artifacts.